Among the MCP server addresses in the Claude for Financial Services README (anthropics/financial-services), `https://mcp.box.com` leads to Box and `https://mcp-server.egnyte.com/mcp` leads to Egnyte. The URL `https://ai.chronograph.pe/mcp` is Chronograph's connector, and `https://premium.mcp.pitchbook.com/mcp` is PitchBook's. Two more complete this group: `https://api.analytics.lseg.com/lfa/mcp` for LSEG and `https://mcp-pub.aiera.com` for Aiera. A subscription or API key from the provider may be needed to use them.